Open one terminal session in the install's deployment directory and stay in it when you move a Docker Compose host of a Claude Enterprise MCP tunnel to a new connect token. In that session you save the token, bring up an extra tunnel client that reads it, and then retire the client that was already running. The brief overlap requires a spare slot, which means that the tunnel has to be under its tunnel client limit.